**Reviewing a teammate's PR that raises a Claude Enterprise member's cap with `user_id="..."` and `period=["monthly"]` as arguments to `spend_limits.set`. Does that shape look right?**

Two things need fixing. The user ID belongs inside a `scope` dictionary, and `period` is one string here. The list form is for the `effective.list` read. In the Python SDK's beta namespace, the Spend Limits API call is:

```python
client = anthropic.Anthropic()

spend_limit = client.beta.organization.spend_limits.set(
    scope={"type": "user", "user_id": "user_01AbCdEfGh"},
    amount="500000",
    period="monthly",
)

print(spend_limit.id)
print(spend_limit.amount)
```

Check the `amount` as well. It is a string in minor units such as cents, so `"500000"` in cents is $5,000. The returned spend limit object carries `id` and `amount`. An Enterprise Admin API key with the `write:spend_limits` scope is required.